# Worked example: a user's notes server next to a managed server in Claude Desktop on 3P

Priya uses Claude Desktop on 3P, version 20.3155.0. She added a local MCP server named `notes` under **Settings > Developer**. Later, her organization deployed a managed MCP server, a connector that administrators push to users' devices, under the same name.

**The name conflict.** Priya's server now shows "Replaced by organization’s server". Claude Desktop doesn't start a user's local server when its name is the same as, or similar to, the name of a managed server. She wants both, so she clicks **Edit config** and, in the file that opens, renames hers to `scratchpad`.

**The widget.** Her server returns an MCP App, an interactive widget shown in place of a plain-text tool result. A widget from a user-added local server, whether the server was added in Developer settings or as an extension, can call tools. Two of its calls meet the organization's settings:

1. The widget calls `wipe_all`. The administrator listed `mcp__scratchpad__wipe_all` in `disabledBuiltinTools`, following the pattern `mcp__<server>__<tool>`. The organization's settings block this tool, so Claude Desktop refuses the call.
2. The widget calls `export`, which the organization's settings set to `ask`. Claude Desktop asks Priya about the call. She is away from her desk and doesn't allow it within 45 seconds, so the call is refused. On the next call she is asked again, because the question comes up for each call, and this time she allows it.

A colleague on a version earlier than 20.3155.0 would see no question in the second case. Those versions refuse a widget's call to an `ask` tool outright.